The reg-feed-watcher skill in Anthropic's claude-for-legal repository (regulatory-legal plugin) instructs Claude never to put an ANPR (Advance Notice of Proposed Rulemaking) or RFI (Request for Information) in the "always material" tier. Claude is told to classify such a notice as review-worthy if any of its issue areas touch the always-material categories in the user's watchlist. The skill's example is an ANPR on open banking in a fintech watchlist, which would be marked review-worthy.